plan-zoom-integration, a skill of the partner-built Zoom plugin in Anthropic's knowledge-work-plugins repository, defines five parts for its output. The plan contains an architecture summary, the Zoom products and APIs required, an auth and scope checklist, and delivery phases. Its last part groups three things together: risks, open questions, and the immediate next action.